In one turn, a film location scouting agent has Claude check 30 candidate sites at once, which adds 30 tool calls and 30 results to the conversation. Its developer fears losing reuse of the earlier history and starts writing code to split the checks into small groups.

On the Claude API, that workaround is unnecessary for prompt caching. The lookback from a `cache_control` breakpoint covers 20 positions, but a run of consecutive `tool_use` blocks counts as one position, and a run of consecutive `tool_result` blocks also counts as one. The 60 blocks take two positions, provided each run is consecutive, so parallel calls do not on their own push the previous request's cache entry out of the window.

Other content added between requests still uses up positions. If it moves the breakpoint 20 or more positions past the last write, a second breakpoint nearer that write is needed.